# Reading one beta request argument by argument: removing `get_weather` in Python

This Claude Messages API call, written with the Python SDK, stops offering a tool after the first user turn. It relies on mid-conversation tool changes, a beta feature.

```python
import anthropic

client = anthropic.Anthropic()

response = client.beta.messages.create(
    model="claude-opus-5-6",
    max_tokens=1024,
    betas=["inline-tools-2026-09-15"],
    tools=[
        {
            "name": "get_weather",
            "description": "Get the current weather for a location.",
            "input_schema": {
                "type": "object",
                "properties": {
                    "location": {"type": "string", "description": "City name"},
                },
                "required": ["location"],
            },
        },
    ],
    messages=[
        {"role": "user", "content": "Say OK."},
        {
            "role": "system",
            "content": [
                {
                    "type": "tool_removal",
                    "tool": {"type": "tool_reference", "name": "get_weather"},
                },
            ],
        },
    ],
)

for block in response.content:
    if block.type == "text":
        print(block.text)
```

**`betas`.** Tool changes are off until a beta header turns them on. `inline-tools-2026-09-15` is the preferred choice on any platform that accepts both headers. Amazon Bedrock and Claude Models on Google Cloud (Google managed) do not support it, so an application there sends `mid-conversation-tool-changes-2026-07-01`. That second header also works on the Claude API, Claude Platform on AWS, Claude Models on Google Cloud (Anthropic managed) and Microsoft Foundry.

**`tools`.** The withdrawn tool is still listed, on purpose. Prompt caching reuses the unchanged opening portion of a prompt, called the cached prefix, and `tools` sits first in it. Dropping an entry would invalidate the cache for the whole conversation.

**The `system` entry in `messages`.** Its `content` is an array. Here it holds a single `tool_removal` block, but `tool_addition` blocks are equally valid, and either kind may share the array with `text` blocks.

**`tool`.** The block points at the tool instead of repeating its schema. Unless the tool is being defined inside the message, this field is a reference of type `tool_reference`, `mcp_tool_reference` or `mcp_toolset_reference`.

**The loop.** It walks `response.content` and prints `block.text` only for blocks whose `type` is `"text"`.